**Showing progress text for an MCP task in `/tasks`**

Progress text that a Model Context Protocol (MCP) server sends only in its initial task answer never appears in Claude Code's `/tasks` view. The view draws on the most recent reply to `tasks/get`, the status request that Claude Code repeats while the task runs. To keep text visible, include it in every such reply, since leaving it out of one reply blanks it. A message from Claude Code itself can replace the server's text. The optional field to send is `statusMessage`.